A liquid-book platform that the advisor did not choose as book of record is left unread for Step 2, the liquid-book step. One platform needs special handling because it also holds alternative investments: until the advisor answers, it is asked only for Step 1 alts fields, a second read collects its liquid fields if it is chosen, and otherwise its Sources entry notes that the liquid book went unread. That platform is Addepar, and the arrangement is described in the alts-brief skill of Anthropic's Claude for Financial Advisors plugin.